**When the authorization server is internal or blocks Anthropic**

An OAuth authorization server may be inside your network, or its source-IP allowlist may block Anthropic. Before adding a connector for an MCP server on a Claude Enterprise MCP tunnel, determine which case you have, because two of them bypass the usual steps. If the tunnel lacks a route to the authorization server, set up OAuth sign-in through the tunnel instead. If a route exists and split metadata does not, the replacement step is to set the Tunnel OAuth configuration.